### Keeping your work safe from VM reclamation

Asking Claude to commit and push regularly is how you hold on to code written in a Claude Code cloud session, provided that session is able to push to a repository. Committing alone isn't enough. In an Anthropic-hosted environment the session's VM can be reclaimed after inactivity, and at most 30 days after creation even when active. Commits that were never pushed and edits to files on that VM are not restored afterward.